**Claude Code checks an artifact's file before uploading it**

Ahead of any upload, Claude Code stops an artifact publish for two text problems: bytes that can't be decoded, or a `U+FFFD` replacement character already present. To help locate the fault, the Artifact tool result gives the line and column of the first occurrence, followed by a tally like `(+2 more)` if there are others. The messages read `the source file is not valid UTF-8 text` and `the source file has the replacement character U+FFFD`.